To add skills, agents, hooks and MCP server integrations to Claude in one package, the pieces are gathered in a self-contained directory. Inside it sit a manifest at `.claude-plugin/plugin.json`, documentation in `README.md`, and MCP server definitions in `.mcp.json`. Subagents are `.md` files in `agents/`, and each subdirectory of `skills/` contains a `SKILL.md` plus a `references/` folder. Such a directory is called a plugin, and this layout comes from the create-cowork-plugin skill for Claude Cowork in anthropics/knowledge-work-plugins.